`model_binding_mismatch` is what the Claude API reports when a conversation is routed to a Claude model that cannot read thinking blocks produced by a different model. The entries appear on the turns of the model that cannot read the blocks, typically the older one. Under preserved thinking, each block's `signature` records which model produced it, and an unreadable block is dropped, not rejected. The cause is a routing decision, not an edit to the history, so these drops are counted separately from prefix breaks, which come from changing earlier conversation content.